**When one of our dynamic workflow runs fails in Claude Managed Agents, what sequence of events should my client expect?**

Expect two events, in a fixed order. In Claude Managed Agents (beta), a dynamic workflow run is a multi-threaded job that the session's agent starts, and you follow it through events on the primary thread's stream. A failing run first sends `workflow_run.error` with an `error` object. After that comes `workflow_run.status_ended`, whose `result.type` is `"error"` and whose `result.error` repeats the same error.

The first event reports the problem, and the second one closes the run. Keep the run in your list of open runs after `workflow_run.error`, and mark it finished only once `workflow_run.status_ended` arrives for that `workflow_run_id`.